**How to measure a retail AI pilot**

These steps follow Anthropic's Enterprise AI Transformation Guide for Retail.

**1. Agree on metrics before launch.** Set concrete success metrics that stakeholders understand and accept before any pilot begins.

**2. Cover several dimensions.** The guide says pilot metrics typically span these six:

- *Adoption:* daily active users, feature utilization rates and session frequency across departments.
- *Efficiency:* time saved on tasks such as product description writing and forecasting spreadsheets, and productivity gains such as inquiries handled per hour.
- *Quality:* 95% accuracy in product information, customer service satisfaction matching or exceeding human agents, and brand voice consistency ratings.
- *Customer impact:* conversion rate improvements from better content, reduced cart abandonment from faster service, higher customer satisfaction scores and increased repeat purchase rates.
- *Revenue and margin impact:* sales lift from personalization, reduced markdowns from better inventory management, improved gross margins, increased average order value and higher customer lifetime value.
- *Satisfaction:* Net Promoter Scores (NPS), task difficulty ratings and willingness to recommend tools to colleagues.

**3. Track weekly.** A weekly check is meant to catch issues early.

**4. Review monthly.** The monthly review serves to identify trends.

**5. Adjust on evidence.** Change the approach based on data rather than assumptions. According to the guide, this routine creates accountability while building confidence in a retailer's AI initiatives.